Former Cowork users looking for their **Global instructions** after moving to the unified Claude experience, where chat and Cowork share a conversation, should go to **Settings > Your Claude**. The Cowork instructions are included in a setting there whose preferences reach every conversation you have with Claude. Review the text to confirm it says what you intend. The setting's name is **Instructions for Claude**, and it is the place for general preferences such as tone.